`client.beta.messages.create` handles both kinds of call in a Python on-demand compaction loop: ordinary turns and the summarization request. Both pass `betas=["compact-2026-09-04"]`, the same model and the same `system`. The stop reason is checked before the code looks for the block. If no summary came back, history stays as it was and the loop asks again after the next turn.

```python
summary = client.beta.messages.create(
    model="claude-opus-5-6",
    max_tokens=16000,
    system=SYSTEM,
    betas=["compact-2026-09-04"],
    messages=history,
    compaction={"type": "summarize"},
)
if summary.stop_reason == "compaction":
    history = [{"role": "assistant", "content": summary.content}]
```